Whether to retry an authorization-related 503 from the Claude Messages API depends on `error.details.error_code`. If an approval that Anthropic holds for the organization was unreadable for the moment, no action was taken, and a retry is correct, honoring any `Retry-After` delay in the response; that case is `authorization_check_unavailable`. If a required check could not be finished and further attempts are pointless, Anthropic support has to be contacted; that case is `authorization_check_inconclusive`.